**Decision guide: applying for the Model Hardware Standard preview**

The Model Hardware Standard (MHS) is a specification for AI agents that operate physical devices. The four questions below reflect the terms that Anthropic published in the Claude changelog on Aug 27, 2026.

**1. Is your organization a scientific research lab or an advanced manufacturer?** Those were the two kinds of organization in the first group to which the MHS research preview was opened.

**2. Do you have instruments of the kind that MHS addresses?** The standard lets AI agents run several lab and manufacturing instruments in parallel. Microscopes, liquid handlers and robotic arms are the examples that Anthropic named. A lab that wants an agent to run a liquid handler and a microscope at the same time matches that description.

**3. Can you supply expert oversight?** Anthropic wrote that "Claude's spatial and physical reasoning has limits that still require expert oversight." The caution was stated for Claude generally, without a model version. A team that plans to use MHS needs experts available to oversee the work.

**4. Does preview status suit your plans?** MHS was made available as a research preview, and the changelog labeled it Beta.

If the answers are yes, the step that Anthropic described is to apply. Access to the research preview was by application.